**Describing structured content when a tool builds its own result**

A Python tool for the Model Context Protocol (MCP) that assembles its result by hand still needs a way to tell the SDK what its structured content looks like. The return type does that job: pair `CallToolResult` with the Pydantic model inside `Annotated`. In the MCP weather server (Python MCP SDK 2.4.0 or higher), the forecast tool uses `Annotated[CallToolResult, Forecast]`, meaning it creates the result object itself and `Forecast` describes the JSON. The alerts tool follows the same pattern with its `Alerts` model:

```python
async def get_alerts(
    state: Annotated[str, Field(min_length=2, max_length=2, description="Two-letter US state code (e.g. CA, NY)")],
) -> Annotated[CallToolResult, Alerts]:
```